Each Monday, a lab manager named Hiro spends his first hour hunting for new publications, and he wishes the roundup were waiting for him. What he needs is an agent, an AI that works toward a goal on its own. The Claude Academy course AI Fluency for Scientists (beta) shows one way to build it with Claude, in three moves. First, he does the work with Claude once in a chat and corrects the results. Second, he has Claude save that work as a skill, which he can trigger again at any time. Third, he gives the skill a schedule, such as every Monday at 9 a.m. If his plan can't schedule work, Hiro triggers the skill himself each Monday.